Keeping a localization project organized means tracking its branches, file versions and tags, and Claude can manage all three from a conversation. The tool list it draws on includes `create_branch`, `list_branches` and `list_branch_files`, alongside `create_project` and `get_project`. All five tools are part of the Claude marketplace connector for General Translation, an AI localization platform aimed at software teams.